**The Claude Community Ambassadors Program: An Overview**

Anthropic runs the Claude Community Ambassadors program for people who build and lead the Claude community in their own city. An Ambassador hosts local events, brings builders together, and partners with Anthropic to shape the future of Claude.

Events are the most visible part of the role. Ambassadors put on meetups, workshops and hackathons for builders where they live, and the gatherings called Claude Community Events are hosted around the world by these Ambassadors. Anthropic supports the events in four ways: it covers event funding, supplies ready-to-use content, provides swag, and promotes the events through Anthropic's channels.

No region or background is excluded. Ambassadors can come from any background and from anywhere in the world, and Anthropic says that it actively prioritizes geographic diversity. A city isn't limited to one representative, since multiple Ambassadors can operate in the same place.

Anthropic describes the people it has in mind with three profiles. Community builders bring people together by organizing meetups, leading local groups, or holding a visible presence on Discord, Reddit or X. Technical users have hands-on experience with Claude Code or Claude Cowork and can help others both get started and go deeper. Claude advocates are excited about Claude and Anthropic's mission; they help others learn and they give honest feedback.